Short prompts are the case to watch when adding caching to a high-volume service on Claude Haiku 5.5. A 500-token prompt falls under the cutoff, while one of 600 tokens is long enough to be cacheable. The line between them sits at 512 tokens, and that figure is the minimum cacheable prompt length for prompt caching on Claude Haiku 5.5 (`claude-haiku-5-5`).